**A deployment command with three arguments**

Deploying a named application to an environment at a given version takes three inputs, which a Claude Code slash command can read as `$1`, `$2` and `$3`. Frontmatter documents them, restricts Bash to kubectl and helm while allowing Read, and picks a model:

```yaml
description: Deploy application to environment
argument-hint: [app-name] [environment] [version]
allowed-tools: Bash(kubectl:*), Bash(helm:*), Read
model: sonnet
```

One pre-deployment check runs bash inline:

```markdown
- Check cluster status: !`kubectl cluster-info`
```

The plugin-dev plugin's frontmatter reference uses this to show all common fields together and titles it "Complex Command".